**Q: I've copied our plugin's guard hook into managed settings on the box we use for Claude Desktop SSH sessions, and only root can edit the scripts. Can I tell my manager nobody can bypass it now?**

No. Copying a plugin's hook into Claude Code managed settings on the remote machine doesn't make it tamper-proof, and neither does locking down the scripts' folder. The hook runs under each user's own login, so a user can get around it. Claude can get around it too, wherever Claude is allowed to change that user's files.

If you need a limit that users can't lift, build it with the remote machine's own accounts and permissions instead of relying on the hook.